A student teacher remembers the title of the OpenSciEd lesson his mentor assigned, but he cannot recall which unit it sits in or its lesson number. He still needs it adapted for three proficiency levels.

The `k12-lesson-differentiation` skill in anthropics/k12-teacher-skills has a lookup for a title without a position. Claude is told to call the Learning Commons Knowledge Graph tool `find_curriculum_lessons` with `author="OpenSciEd"` and the `lessonName` mode:

```
lessonName="<words from the lesson title>"
```

Only distinctive content words from the title go into the value. Grade, unit and lesson numbers are omitted. Results come back best-match-first.

The mode applies when the teacher names the lesson by title and also when the title is visible in an uploaded or fetched lesson. If the curriculum position is available, the skill prefers `ordinalName`, the most precise mode.